**If I'm reading this correctly, data protection questions in the claude-for-legal plugins land on the same command whether the privacy plugin or the AI governance plugin spots them. Have I got that right?**

Yes. Anthropic's claude-for-legal repository describes two triggers with one destination. The privacy plugin detects when an AI use case involves personal data. The AI Governance plugin (`ai-governance-legal`) detects when an impact assessment raises data protection issues. In both cases the handoff is to this command:

```
/privacy-legal:pia-generation
```

Both handoffs carry the same condition: they apply if that plugin is installed. They belong to the "plugin triangle" of AI governance, product counsel and privacy, where handoffs are explicit and the plugin states which question to answer on the other side.